**Q: I turned on "Always allow mailbox search" in Claude for Outlook, but Claude still asked before searching mail with the Microsoft 365 connector. Why?**

That switch only governs the add-in's own mailbox access. A search that runs through a connector follows the approval for that connector instead.

In Claude for Outlook, each connector action needs your approval unless you have selected the connector's own "Always allow" button on its approval card. For the Microsoft 365 connector, the button reads "Always allow Microsoft 365 tools". Some cards don't offer the button at all: sending mail or Teams messages through the Microsoft 365 connector is approved each time, and on a direct connection to Anthropic your Claude organization's admins may have removed the button.